Reviewing a proposal, a head of product notices that a team promises 6% monthly improvement on a measure that has been climbing 5% a month on its own. The goal looks respectable on paper, yet it asks for little beyond what is already happening.

The metrics-review skill in Anthropic's product-management plugin uses those very figures as a warning about trajectory, meaning the metric's current trend: "If the metric is already improving at 5% per month, a 6% target is not ambitious." A target has to account for where the metric is already heading.

The skill also recommends two targets that reflect the team's confidence. The "commit" target is one held with high confidence, and the "stretch" target is ambitious. The head of product can return the proposal and ask for both, each set with the existing trend in view.